A Zoom OAuth request needs a `redirect_uri` that is present, not null, and in agreement with the app's configuration. Should the value be left out, sent as null or entered wrongly, the request fails with "Redirect URI mismatch." Comparing the `redirect_uri` in the request with the app configuration, and correcting how it was entered, is what the Zoom plugin's `oauth-errors.md` file advises. The code for this failure is OAuth error 4709.